The Opus 5 line has three Anthropic prompting guides, each describing a step from what came before:

- **Claude Opus 5**, versus prior Opus models: response length and verbosity, user-facing progress updates, written deliverable length, task scope and over-verification, subagent control, and self-correction.
- **Claude Opus 5.5**, versus Claude Opus 5: areas such as prompts written for thinking disabled and tools for complex visual inputs.
- **Claude Opus 5.6**, versus Claude Opus 5.5: areas such as research and long agent tasks, progress updates, and the detail and length of written work.